**Q: Before I try task budgets on our Claude coding pipeline, I'd love to know what I'm giving up. Do they hurt results?**

Somewhat, yes. A task budget is an amount the model can see and pace itself against. When Anthropic measured it on coding, pass rate fell by a few points as the budget tightened, while cost per task fell by a much larger share. The exchange was favorable in those runs, but it is not constant: the price in pass rate grows the tighter the budget gets, and very tight budgets can produce refusal-like behavior.

Those measurements are directional, so test budget values on your own eval, one change at a time. Task budgets are in beta and not available on every current model.